The database schema for a floral-delivery startup's job tracker has a pass/fail column, which turns out to be too narrow for Access Transparency checks. `axt-verify`, Anthropic's verifier for Claude Platform's transparency log (beta), gives each event one of four outcomes:

- **Verified:** a leaf (log entry) rebuilt from the served event is committed at the event's index in the signed log.
- **Pending:** the event's index is beyond the latest published checkpoint, the signed summary of the log.
- **Not logged:** the event was served without an index.
- **Failed:** verification failed, which corresponds to exit status `1`.

The report shows a count of events per outcome, your origin, the tree size and root hash of the verified checkpoint, and the tree size that the append-only check started from. To load it into the tracker, pass `--json`, which emits the same report as one JSON object on each line.